**Quick sanity check wanted: which method and arguments send one question to Claude from Python?**

The method is `client.messages.create` in the Anthropic Python SDK. A basic Claude API request passes a model name, a `max_tokens` value and a list of messages:

```python
import anthropic

client = anthropic.Anthropic()

response = client.messages.create(
    model="claude-opus-5-6",
    max_tokens=16000,
    messages=[
        {"role": "user", "content": "What is the capital of France?"}
    ]
)
```

Each entry in `messages` is a dictionary with a `role` and a `content`, and your question is a `user` entry. The client resolves credentials from the environment: `ANTHROPIC_API_KEY`, `ANTHROPIC_AUTH_TOKEN` or an `ant auth login` profile. The reply arrives in `response.content` as a list of content blocks, so check each block's `.type` before reading `.text`.